A developer at a small online shop has years of AWS infrastructure described in Amazon's template files, and the team has decided to manage it as Pulumi programs instead. He wonders whether Claude has anything built for that move.

The Pulumi plugin for Claude includes a skill named `cloudformation-to-pulumi`. According to the plugin's listing, it converts, migrates or imports AWS CloudFormation stacks or templates into Pulumi programs. The listing says to load the skill whenever a user wants to move from CloudFormation to Pulumi or to convert a CFN template, where CFN is short for CloudFormation. Both stacks and templates are named as inputs, so the developer's template files fall within its description. With the plugin added to Claude, he can ask to convert a CFN template, which is one of the requests the skill is meant for.